**Q: The Claude tool runner manages the conversation, so in Java it presumably cleans up its streams as well. Can I skip closing them?**

Closing them is your job. The tool runner (beta) runs your tools and manages conversation state. Calling `runner.streaming()` on a `BetaToolRunner` in the Java SDK gives you a `StreamResponse<BetaRawMessageStreamEvent>` for each turn, and each `StreamResponse` must be closed after use. A try-with-resources block inside the loop handles it:

```java
for (StreamResponse<BetaRawMessageStreamEvent> stream : runner.streaming()) {
    try (stream) {
        stream.stream().forEach(event -> IO.println("event: " + event));
    }
}
```

Since a new `StreamResponse` arrives on every turn, `try (stream)` belongs inside the `for` loop. The events for the turn come from `stream.stream()`. The runner itself is built with `client.beta().messages().toolRunner(...)`.